**How long a host keeps skill metadata from an MCP server**

As long as a skill's `SKILL.md` instructions are still in model context, the host that loaded them from an MCP server holds on to the metadata record it loaded them with. The departure of `SKILL.md` from context is the earliest end point, and the host may still be acting on the skill afterward. In the MCP Skills extension, identified as `io.modelcontextprotocol/skills`, this held record is the skill entry, and its manifest is called the retained manifest.